**Still signed in as admin**

Ines administers the office room booking system, and the terminal tool on her computer is signed in with her admin account, which can cancel any booking. She wants Claude Code to use that tool to reserve rooms for her team, and nothing more.

The saved sign-in is the thing to fix first. When Claude uses a command line tool (CLI), it can do anything the CLI's saved sign-in allows. With Ines's admin account, Claude could cancel any booking too. This matters because Claude Code can run commands on its own.

Before letting Claude Code run a command like the one below, she should sign the CLI in with an account that can do only what Claude needs:

```
rooms book --people 6 --at 14:00
```